**Effort `xhigh` or `max` with thinking turned off**

Using effort level `xhigh` or `max` in Claude Code while thinking is off produces an error, and version 2.1.243 (August 25, 2026) made that error more informative. The message now stated the effort level in use, identified the setting that had disabled thinking, and offered this command as the fix:

```
/effort high
```